**Q: I assumed `runner/runner.mjs` in Anthropic's Vercel self-hosted sandbox quickstart was a hand-written agent loop over a simulated filesystem. Is it?**

No on both counts. In the claude-quickstarts Vercel demo, `runner/runner.mjs` is the Anthropic TypeScript SDK's `EnvironmentWorker.handleItem()`, the SDK method that services a single work item (a session taken from the self-hosted environment's queue) that something else has already claimed. Here the claiming is done by the Vercel Function. The runner uses the default toolset of six tools: `bash`, `read`, `write`, `edit`, `glob` and `grep`. Those tools act on the Vercel Sandbox's real filesystem, so a file the agent writes or edits is an actual file inside that Sandbox.